Tomás runs the help desk at an architecture firm. A designer reports odd output from the firm's drawing-review add-on in claude.ai, and Tomás needs to know exactly which build people are getting. Until now he has guessed from a spreadsheet of upload dates.

The Plugins API, offered to Claude Enterprise organizations only, records this directly. The `BetaPlugin` object, which the Create Plugin endpoint (`POST /v1/organizations/plugins`) returns, has a string field `served_version_id`. It identifies the version of the Plugin that claude.ai serves to members:

```json
"served_version_id": "pluginver_01K9wPcHd4Rm2Tx8Vq6Ln3Sb"
```

That ID belongs in the ticket. The neighboring field `latest_version_id` names the newest version, which is not always the one members receive. Fields such as `display_name`, `description`, `components` and `content_scan` also describe the served version.